**Q: I've only ever asked Claude Tag quick questions. How do I hand it an actual job?**

Delegating a whole task or an ongoing responsibility to Claude Tag goes through four steps. First you pick the work, then you write the request, then you let Claude work, and finally you review the result before using it.

The request needs more than a one-off question does. Before you send it, ask yourself what Claude would have to understand in order to know three things: when it should step in, when the work is finished, and how to make a decision while you are away. A request that covers those three points gives Claude Tag enough to carry a larger job without you watching each move.